While Claude Code hunted for leftover references to a deleted function, Anton watched failures pile up in the transcript. A search that found nothing was flagged as a failed command, and an edit was held up by a check even though Claude had just viewed the file with `head`. Anton wondered whether his shell was misconfigured.

These were spurious tool errors, and Claude Code 2.1.144 (May 19, 2026) reduced them in two ways. Viewing a file with `head` or `tail` began to satisfy the read-before-edit check. And a "no matches" result, meaning exit code 1, from `egrep`, `fgrep`, `git grep` or `git diff` was no longer reported as a command failure.

Anton has nothing to reconfigure in his shell for this. He runs `claude --version` and updates if his installation is older than 2.1.144.